**Four mistaken beliefs about Managed Agents dreams**

In Claude Managed Agents, a dream is an asynchronous job that reads a memory store (an agent's saved notes) plus past session transcripts and writes a reorganized output store. The feature is in research preview on the Claude API. Each belief below leads to a wrong design.

**"A memory store stays tidy as the agent uses it."** Agents write to memory in small, local steps. Across many sessions the store collects duplicates, contradictions and stale entries, and dreams exist so that Claude can look back over past sessions and clean this up.

**"Without a memory store, dreaming is unavailable."** A dream does need a store as input, but the store may be empty. If transcripts are all you have, create an empty memory store and hand it over as the `memory_store` input.

**"Once the status is `running`, the output store ID is there."** The ID shows up in the `outputs` array (`Outputs` in C# and Go) only after the workflow has cloned the input store, which happens shortly after the dream starts running. Code that reads the first element immediately may find an empty array, so it should allow for that short gap.

**"The `instructions` field can patch a line."** Directives such as "change sentence X to Y" or "fix the count in section Z" generally change nothing, because the pipeline synthesizes from its inputs and does not edit the store's text. For a correction to one memory, call the Memory Stores API on the output store.